**One-liner to get every answer out of a `claude -p` JSON run, not just the last one?**

Pipe the output through jq:

```bash
claude -p "Run the test suite in the background and report the result" \
  --allowedTools "Bash" \
  --output-format json \
 | jq -r '.earlier_results[]?, .result'
```

This prints Claude's earlier answers and then the final turn's text. It's needed because, when background work starts another turn, `result` carries only the last turn's text. The `earlier_results` array, available in Claude Code v2.1.353 or later, lists earlier answers oldest first and appears only when Claude answered in an earlier turn.